Halfway through triaging support tickets, Jonah types the command for a workflow that his helpdesk connector offers in Claude Code. The reply is `Unknown command`. A colleague had a variant of this: Claude answered her command as though it were an ordinary sentence. Jonah starts looking for how to reinstall everything.

No reinstall is called for. The workflow is an MCP skill, a skill served by a Model Context Protocol (MCP) server. When its command produces `Unknown command`, or Claude treats the command as text, the remedy in Claude Code is to send it again.

A different message needs a different step. If a prompt shows `Claude Code could not read whether your organization limits this connector`, Jonah should restart Claude Code. If skills remain missing, the `claude --debug=mcp` log is one of the things to check.